**Q: My understanding is that Gainsight (CS) in the Claude marketplace is read-only: Claude can look things up but can't change anything in Gainsight. Correct?**

No, that is mistaken. According to the listing, Gainsight (CS) lets Claude take action with write-back to Gainsight, meaning that changes go into Gainsight itself. The listing names four such actions: updating records, managing CTAs, logging activities and building success plans. Write-back also appears in the listing's tagline, "Query, write back and automate with real-time CS data." Looking up data in natural language is one part of what the listing describes, and acting on Gainsight is another.